**`top_k`, `top_p` and `temperature` as call arguments on 1.x**

`top_k`, `top_p` and `temperature` are sampling parameters that break when passed as arguments to calls in the `anthropic` Python SDK 1.x. Deleting them is the default fix. Moving one into `extra_body` is justified only if three conditions are all true: the code still sends Claude API version `2023-06-01` after the upgrade, the call pins an older model, and the code visibly depends on the setting.